`ANTHROPIC_DEFAULT_OPUS_MODEL`, `availableModels` and `deniedModels` can each narrow which Opus models Claude Code has to work with. Claude Code 2.1.314 (October 30, 2026) changed what happened to a flagged request when one of them left only an older Opus model, or none. In that situation the request was retried on another model, where previously it ended in a refusal.